**Q: I'm new to this. Halfway through a Claude Code session on Vertex AI, I got a message starting "Switched to … because … is not available". What happened, and can I carry on?**

You can keep working. Google Cloud's Agent Platform (formerly Vertex AI) rejected your session's model as unavailable in your project or region, so Claude Code moved the session to another model. The message starts with `Switched to <fallback> because <model> is not available`. Example causes are an administrator disabling the model in Model Garden, or the model not being served in your region.

If you configured a fallback model chain, Claude Code switches to your configured fallback instead. Without a chain, the switch isn't guaranteed: a session on a pinned model, for example, gets a failed request.